Endless rounds of subagents in a Claude Agent SDK application can come from a hook that retriggers itself. When a background subagent finishes and reports back, the hook that launched it fires once more and launches another. Counting breaks the cycle: keep a variable shared across calls, stop spawning when it reaches your limit, and zero it each time the app submits a new prompt from the user. The hook event exposed to this problem is `UserPromptSubmit`.